**New `Anthropic::Client` for every Claude call, or one for the whole app?**

*I've been writing `Anthropic::Client.new` inside each method that calls Claude, since I figured a client is just a holder for my settings. A reviewer flagged it. Why?*

A client holds more than settings. In the Anthropic Ruby SDK, every `Anthropic::Client` instance owns its own HTTP connection pool, and the default pool size is 99. Building a client per call therefore creates a separate pool each time. The recommendation for most settings is to create the client once per application and reuse it:

```ruby
ANTHROPIC = Anthropic::Client.new

def greet
  ANTHROPIC.messages.create(
    max_tokens: 1024,
    messages: [{role: "user", content: "Hello, Claude"}],
    model: Anthropic::Model::CLAUDE_OPUS_5_6
  )
end
```

Client instances are threadsafe, so multiple threads can use that one object.